**Q: I'm new to subagents in Claude Code. A card asked me to approve a subagent's plan, I started typing a reply, and it jumped to No. How am I meant to answer?**

Use the arrow keys and Enter. Claude Code 2.1.326 (November 16, 2026) changed the card for approving a subagent's plan to offer two choices:

- "Yes, and switch to default (ask each time) for this session"
- "No"

Typed text moves to No, which is what happened when you began writing. To approve the plan, move to the first choice with the arrow keys and press Enter. As its label says, approving also switches to default, which asks each time, for this session.